**Q: My Claude Desktop export is too big, and the dialog has no option to shorten the dates. I figure I'll just delete some chats, since my slide decks are stored separately anyway. Right?**

Deleting is the right step, but your decks aren't safe from it. When a Claude Desktop on third-party (3P) export is over the import limit of 20 GB or 5,000,000 files and the dialog doesn't offer **Shorten date range**, you delete sessions from the last 30 days that you no longer need and export again.

Deleting a chat also deletes the live artifacts (interactive pages), designs, and slide decks made in that chat. Before you delete anything, save a copy of each one you need on the old device. To move all your sessions, ask your administrator to copy your data instead.